**Requiring Enterprise-only Claude accounts on a company domain**

An organization on Claude Enterprise that wants no non-Enterprise Claude accounts on its verified domain can enforce that rule across the whole organization, but the decision is permanent. Because there is no way to undo it, the admin should finish the domain claiming prerequisites and look through the affected accounts beforehand, and the interface asks for a prominent confirmation. The policy is called domain capture. To enable it, go to Organization settings > Organization and access, scroll to Security, and switch on "Migrate accounts using your domain".